**What does a filled-in `InputResponses` look like in MCP 2026-07-28?**

*Say the server sent an elicitation request keyed `github_login` and a sampling request keyed `capital_of_france`. Could someone show the client's reply?*

`InputResponses` is the Model Context Protocol map of the client's results, stored under the keys the server used in `InputRequests`:

```json
{
  "github_login": {
    "action": "accept",
    "content": { "name": "octocat" }
  },
  "capital_of_france": {
    "role": "assistant",
    "content": {
      "type": "text",
      "text": "The capital of France is Paris."
    },
    "model": "claude-3-sonnet-20240307",
    "stopReason": "endTurn"
  }
}
```

The two values have different shapes. The elicitation answer carries `action` set to `"accept"` plus `content` with the requested `name`. The sampling answer carries `role`, a text `content` object, the `model` string and a `stopReason` of `"endTurn"`.